# Meeting minutes: picking a sandbox for the chart-rendering agent

**Topic.** A new agent on Claude Managed Agents turns CSV files into charts. The team needed to settle its environment, the configuration of the sandbox in which the agent's tools run.

**1. New or existing environment.** Ana assumed that each agent requires its own. Wei corrected this: environments are shared across agents, so the first step is to look at what already exists. Action: Wei checks whether the reporting agent's environment fits before anyone creates another.

**2. `cloud` or `self_hosted`.** These are the two types. The group went through the three reasons to self-host. Must the tools run on our infrastructure? No. Are there secrets that can't leave it? No. Does the job depend on binaries or data that the cloud container won't have? No, because the plotting library can be installed. Decision: `cloud`.

**3. Note for a possible AWS move.** Dmitri recorded two differences that would apply if the team later self-hosts on Claude Platform on AWS. The worker there authenticates with IAM, not with an environment key, and sessions there can't attach memory stores.

**4. Networking mode.** Ana proposed leaving it unset. The group agreed to state it explicitly and not depend on the API default. `unrestricted` is meant for agents that must reach hosts nobody can list ahead of time, and this agent has no such need. Decision: `limited`, opened only as far as the job requires.

**5. Package installs.** The agent installs its plotting library at run time. Under `limited` networking that takes `allow_package_managers: true`. Action: Wei confirms that this setting is present in whichever environment is chosen.